Empty gray bubbles stack up in a homebrewing recipe assistant. It draws a new bubble for every piece of reasoning that Claude Sonnet 5.6 streams, and early in a reply those pieces contain nothing.

This is the expected timing for two models on the Claude Messages API. With `"display": "summarized"` in the `thinking` parameter, Claude Opus 5.6 and Claude Sonnet 5.6 send the thinking summary after the reasoning ends, not while it is under way. The application sees a pause first. Any `thinking_delta` events (the deltas that carry thinking text) received during that pause have an empty `thinking` string.

The assistant can skip drawing when `thinking` is empty, keep one waiting indicator on screen, and replace it once a `thinking_delta` with text arrives. The timing depends on the model: on some models the summary streams while Claude thinks.